`AnthropicGoogleCloud` is the SDK client for Claude Models on Google Cloud (Anthropic managed) in Python and TypeScript. The client is in beta, and the other SDK languages use different names for it:

| Language | Client |
| --- | --- |
| C# | `AnthropicGoogleCloudClient` |
| Go | `googlecloud.NewClient()` |
| Java | `GoogleCloudBackend` |
| PHP | `Anthropic\GoogleCloud\Client` |
| Ruby | `Anthropic::GoogleCloudClient` |
| Rust | `google_cloud::Client` |